An insurance quoting service hosts its database on Azure and sends connections through the built-in pooler. The platform engineer also wrote the database connection strings by hand a year ago. The plan is to upgrade self-hosted Claude Managed Agents from 0.18.0 to 0.20.0 without touching either.

That plan carries two risks. Azure's built-in pooler is PgBouncer, and any deployment that uses PgBouncer in transaction mode must change how its servers connect before upgrading. Skipping this step can end sessions permanently, so it has to come ahead of the switch to the new release.

The hand-written strings are the other hazard, because some forms of connection string stop the server from starting. Check each one before the maintenance window. During that pass, confirm that strings using a password have `sslmode=verify-full` or `require_auth=scram-sha-256`; the latter works only if both the database and the pooler support SCRAM authentication.